A wine-pairing app suggests a bottle for each dish, and its sommelier consultant wants to read why Claude Fable 5 matched a Riesling with a curry. The developer knows that the model thinks before answering, yet finds no readable reasoning in the responses.

The `thinking.display` setting controls this. At the June 9, 2026 launch of Claude Fable 5 and Claude Mythos 5, it defaulted to `"omitted"`, the default that Claude Opus 4.8, Claude Opus 4.7, and Claude Mythos Preview also used. Switching among those five models would therefore change nothing for the consultant.

To receive readable thinking summaries, the request set `display: "summarized"` inside `thinking`. What came back was a summary: Claude Fable 5 and Claude Mythos 5 never returned the raw chain of thought. The app can send that setting on the requests that the consultant reviews.